Blank Panel Triage is a 60-second routine in the Zoom Apps SDK preflight runbook, part of the partner-built Zoom plugin in anthropics/knowledge-work-plugins. It confirms five things about a Zoom App whose panel is blank:

1. The app URL is HTTPS and reachable directly in a browser.
2. The exact host, including subdomain differences, is allowlisted in Marketplace.
3. There is no redirect loop, which appears as repeated 30x responses in the network tab.
4. CSP and X-Frame-Options headers do not block Zoom's embedded browser.
5. The local tunnel URL in the app config matches the currently active tunnel.